**I'm new to Anthropic's small-business plugin. Does the report-builder skill come with any ready-made reports saved in it?**

No. The report-builder skill, part of the small-business plugin in the GitHub repository anthropics/knowledge-work-plugins, keeps a reference file called `reference/saved_reports.md`, and that file ships empty. Its job is to hold report definitions that you, the business owner, have already built, so it has nothing to list until you have made one. In a fresh copy, the Reports part of the file reads only: "No saved reports yet. The first one gets appended here after its first run." Your first definition is added once that report has been run.